**Is there a parameter that switches who pays, for cases where a linked customer gets refused?**

There is. In Claude Platform OAuth linked billing (beta), resend the request with `bill_to` set to `"self"` in `billing_policy`, and the cost goes to you:

```json
{
  "billing_policy": {
    "bill_to": "self"
  }
}
```

Authenticate this request as your operator service account, not with a customer's access token. Requests that send `billing_policy` need the beta header `user-profiles-billing-2026-10-01`.

Check one restriction before building on this fallback: an organization that Anthropic has limited to billing customers can't pay for requests itself.